A token count and a duration that are not saved when a subagent finishes are lost, because nothing else stores them. The JSON schemas reference for skill-creator (in the anthropics/claude-plugins-official GitHub repository) gives this warning for run timing: "Save these immediately — they are not persisted anywhere else and cannot be recovered after the fact." The two values come from the task notification issued on completion of the subagent task. They are named `total_tokens` and `duration_ms`, and they belong in `<run-dir>/timing.json`.

```json
"total_tokens": 84852,
"duration_ms": 23332,
"total_duration_seconds": 23.3,
```